Retrieved documents that repeat and a question that changes do not need separate messages in a Claude API request. Both fit in a single user message once they are split into two text blocks, the repeated material first and the question second.

```json
"messages": [{"role": "user", "content": [
  {"type": "text", "text": "<shared context>", "cache_control": {"type": "ephemeral"}},
  {"type": "text", "text": "<varying question>"}
]}]
```

Since the question is different each time, it stays unmarked. The prompt caching breakpoint, `"cache_control": {"type": "ephemeral"}`, sits on the shared block alone.